The social-content-engine skill in Anthropic's Small Business plugin specifies what Claude should do when an owner asks for "more" content. Claude is to extend from the existing themes rather than invent a new content strategy: look at what performed, keep the shape of it, and change the subject. If analytics are not connected, Claude asks which posts the owner liked. The skill describes that answer as a real signal that costs one question.